**`Bus error` from Claude Code on Linux**

`Bus error` is the message a Linux shell reports when a Claude Code session crashes because its executable became unreadable mid-session. Claude Code reads parts of its own executable from disk while it works, not only at startup. A file that is truncated or deleted on network storage while a session is active is one example of how the executable becomes unreadable and the session ends.